# Worked Example: Styling a Slide with Golden Hour

Suppose a restaurant needs a slide that announces a new menu, and the designer picks Golden Hour, a theme in the theme-factory skill of Anthropic's anthropics/skills GitHub repository. The theme gives each of its colors a role and names a font for each kind of text. The placements below are one way to apply those roles to the slide.

**Step 1: the background.** Golden Hour assigns neutral backgrounds to Warm Beige, so the slide is filled with `#d4b896`.

**Step 2: the words.** Chocolate Brown, `#4a403a`, has the role "Dark text and anchors." The title and the dish descriptions take this color, which puts dark text on the neutral ground.

**Step 3: the fonts.** The title is a header, and the theme sets headers in FreeSans Bold. The dish descriptions are body text, so they go in FreeSans.

**Step 4: the main emphasis.** The designer wants one element, a marker beside the featured dish, to draw the eye first. Mustard Yellow is the theme's bold primary accent, so the marker is colored `#f4a900`.

**Step 5: the supporting color.** A band along the bottom of the slide needs color without being the main accent. Terracotta, `#c1666b`, is the warm secondary color, and it fills the band.

The finished slide has a Warm Beige field, Chocolate Brown text in FreeSans Bold and FreeSans, a Mustard Yellow accent and a Terracotta band.